**How an MCP Resource Reaches a Prompt**

The Model Context Protocol (MCP) lets a server supply data to an application built around an AI model such as Claude. One way to supply it is a *resource*, which is data the server exposes so that it can be placed straight into a prompt. No tool call is required to get at the information, and this makes resources a more efficient way to give a model context.

Two messages carry a read. The MCP client, which is the part of the application that talks to the server, sends a `ReadResourceRequest`. The MCP server answers with a `ReadResourceResult` that holds the resource data. Application code can then put that data directly into the prompt it is building.

The example application in Claude Academy's course on Claude with Google Cloud's Vertex AI shows this exchange in use. A user refers to a document by typing something like "@report.pdf". To offer autocomplete suggestions, the application code needs the names of the available documents. The MCP client gets them by reading the resource `docs://documents` from the server and handing the document names back to the code.

Efficiency is the key advantage of putting resource content into the prompt. Because the document is already in the prompt when it arrives, Claude has the content immediately and does not need additional tool calls to access it.